A used-car pricing agent calls server tools, begins writing its estimate, and is then cut short by a Claude refusal. The developer's handler throws away the half-written text and resends the original question to another model with the discount token, which is rejected.

Under fallback credit (beta, Messages API, header `fallback-credit-2026-07-01` on both requests), if server tools have run and `stop_details` shows `fallback_has_prefill_claim` as `true`, the token works only on a retry that continues the response. Continuing means appending the refused `content` as one final assistant message, without tool calls that have no result and with trailing whitespace trimmed. In Python:

```python
if details.fallback_has_prefill_claim:
    blocks = [block for block in response.content if block.type != "tool_use"]
    if blocks and blocks[-1].type == "text":
        blocks[-1] = blocks[-1].model_copy(update={"text": blocks[-1].text.rstrip()})
    messages = [*messages, {"role": "assistant", "content": blocks}]
```

The retry sends these `messages` with `fallback_credit_token`. The fallback model picks up from there, and the finished server tools don't run again.